**How fast did Lovable's revenue grow after launch?**

According to Anthropic's customer case study, Lovable launched in November 2024 and reached $200 million in annualized recurring revenue (ARR) 12 months after that launch. When the case study was written, the figure stood at $400 million ARR, twice the one-year mark. Lovable is the startup whose product builds production-grade software from a plain-language description of an app, and it uses Claude to do so. The $400 million number reflects the time of writing and should be read as a snapshot from then.